The platform team at an online furniture retailer wants newer software for the link between Claude and its inventory system, but nobody remembers which version was installed. The link is an MCP tunnel in Claude Enterprise, and its page in claude.ai under **Organization settings > Tunnels** gives the answer.

The team sees three things on that page: a **Connect tokens** section is present, there is no **Beta** badge, and there is no **Beta token**. Together these signs mean that the tunnel runs release 3.0.0 or later. The team therefore follows the normal procedure for upgrading to a new release: verify the release, rebuild any self-built images, prepare the release, apply the change, and test with a tool call. Neither the replacement path for beta tunnels nor the alpha upgrade path applies.